**Walking through every Claude Tag Slack workspace**

An organization with more than 20 set-up Slack workspaces will not see them all in one default call to Claude Tag's List Slack Workspaces endpoint in the beta Claude API. A page can hold between 1 and 100 workspaces. To continue, send back the cursor from `next_page` until that field comes back null, and keep `include_inherited` unchanged between requests, because a cursor cannot resume a request with a different value. Page size is controlled by `limit`, and the cursor goes in `page`.

```
GET /v1/organizations/claude_tag/slack_workspaces?limit=50&include_inherited=true&page=<next_page>
```